An engineering lead at a logistics firm sketches her AI coding setup like an org chart: one helper plans, one writes code, one tests, one reviews. Is that the right way to divide it? Anthropic's article "Building multi-agent systems: When and how to use them" (January 23, 2026) calls splitting by type of work often counterproductive. Its second check before adopting multiple agents is that decomposition follows context, not problem type: "Group work by what context it requires, not by what kind of work it is."

The reason is that each handoff loses context. In one experiment the article describes, planner, implementer, tester and reviewer subagents spent more tokens on coordination than on actual work. For her, the advice means that the agent building a feature also writes its tests. She can split where context is truly isolated, such as frontend and backend work with a well-defined API contract.